# Briefing: reading and writing in Zoom Whiteboard MCP

Zoom's Whiteboard MCP (Model Context Protocol) server is bundled as a connector in the partner-built Zoom plugin for Claude, kept in anthropics/knowledge-work-plugins. The plugin's `zoom-mcp/whiteboard` skill gives the server's current tool surface as eight tools, which can be sorted by the verb in their names.

| Verb | Tools |
|---|---|
| List or get | `list_whiteboards`, `get_a_whiteboard` |
| Create | `create_a_whiteboard`, `create_a_whiteboard_by_script`, `create_a_whiteboard_for_brainstorming`, `create_a_whiteboard_for_meeting_summary`, `create_a_whiteboard_for_strategy_analysis` |
| Update | `update_a_whiteboard_metadata` |

These raw names are the authoritative ones in the skill's guidance, since some MCP clients show server tools under a namespace in their UI.

The OAuth scopes, which are the permissions a token carries, come in a read kind and a write kind. Reading uses `whiteboard:read:list_whiteboards` and `whiteboard:read:whiteboard`. A third scope, `whiteboard:write:whiteboard`, appears as write-capable Whiteboard metadata that the gateway advertises.

For reading, the skill prescribes an order. The caller starts with a user OAuth token that holds the Whiteboard read scopes. Next comes `list_whiteboards`, which shows the whiteboards that are accessible and lets the caller confirm the right `whiteboard_id`, the identifier of the board. The workflow ends with a call to `get_a_whiteboard` that passes the confirmed `whiteboard_id`.